**Hi! I'm building a cross-platform test matrix for background compaction and want one model per run that's valid in every cell. Would a Haiku work?**

Claude Haiku 5.5 would, and it is the only Haiku model listed for background compaction at all. Background compaction (beta) writes a conversation summary while the conversation continues, and six models appear on every platform's list for it: Claude Opus 5.5, Claude Opus 5, Claude Opus 4.8, Claude Sonnet 5.5, Claude Sonnet 5 and Claude Haiku 5.5. Any of those covers the Claude API, Amazon Bedrock, Amazon Bedrock (bedrock-runtime), Claude Platform on AWS, Google Cloud (Google managed) and both Microsoft Foundry hostings. Every other model is absent from at least one list.